MCP Apps, the Model Context Protocol extension proposed in SEP-1865 (created 2025-11-21), was written to fill a specific gap. At the time of the proposal, MCP had no standardized way for servers to deliver rich, interactive user interfaces to hosts. The proposal stated that this absence blocked many use cases requiring visual presentation and interactivity that go beyond plain text or structured data.